`Unexpected error during validation: <reason>` is the verdict line for exit code `2` of `claude plugin validate`, the Claude Code command that checks plugin and marketplace manifests. It indicates that the validator itself failed, for example because a path couldn't be read. If the run used `--json` (Claude Code v2.1.259 or later), an exit `2` leaves stdout empty with no JSON report, and the error message is sent to stderr.